Priya is a freelance developer opening the Claude Console for the first time in weeks, and she wants to know how she can get into her account before she starts work. The Claude Console login page gives her two options. The first is "Continue with Google," which signs her in with her Google account credentials. The second is "Continue with email," which sends a login link to the email address that she types in. If Priya would like to use her Google email address and password, she picks the Google button. If she would rather sign in through a message in her inbox, she enters her address and picks the email button. Either one leads to her Console account.